Fatima maintains a large codebase with rules that apply only to certain file types and extra instruction files in several subfolders. Some of them seem to take effect late or not at all, and she has been quizzing Claude about what it has read.

A log is more dependable than quizzing, and Claude Code offers one through the `InstructionsLoaded` hook. Hooks are shell commands that run at fixed lifecycle events, and this one can record which `CLAUDE.md` and rules files are loaded, when each loads, and why. That record suits her two hard cases: path-specific rules in `.claude/rules/`, which load when Claude works with matching files, and `CLAUDE.md` files in subdirectories, which load on demand and don't appear under **Memory files** in `/context all`.